To block copied requests, Viktor made his gateway remember every token ID and refuse any it had seen before. Now Claude's first request in a Slack session succeeds and follow-up requests get refused.

The rule conflicts with how Claude Tag's Federated agent access uses identity tokens. Claude reuses a token for a session's requests to the same gateway for about five minutes, half the token's 10-minute lifetime, or until the gateway answers 401 to it. This is current behavior and may change. A busy session can also use many tokens at the same time.

A gateway therefore sees new values of `jti`, the token's unique ID, often, and it sees the same `jti` on many requests. Viktor removes the rule, since a repeated `jti` must not be treated as a replay at a gateway. Google Cloud and an authorization server each see a token once per exchange.